Phase 1 of the worked example for job-post-builder, a hiring skill in Anthropic's Small Business plugin, is the extraction step. Claude is shown reading the user's hiring request and pulling out nine fields: role title, team or function, key responsibilities, must-haves, nice-to-haves, location, compensation, interview process and offer delivery method. In the example's invented Senior Product Manager request, the must-have is 5+ years of PM experience, the nice-to-have is a fintech or payments background, and the offer delivery method is DocuSign.